**Worked example: sizing a workbook before asking Claude for M365 to edit it**

An analyst wants Claude for M365 to restructure an Excel workbook with three sheets. First she estimates its total used cells across all sheets, the measure that Claude for M365's file-size guidance uses for Excel.

On each sheet she presses Ctrl+End, which moves to the last cell, and multiplies the last row's number by the last column's number.

| Sheet | Last cell | Column × row | Cells |
| - | - | - | - |
| Orders | Z100000 | 26 × 100,000 | 2,600,000 |
| Returns | H50000 | 8 × 50,000 | 400,000 |
| Regions | T20000 | 20 × 20,000 | 400,000 |

The three results add up to 3.4 million cells. This figure can overstate the real data, because formatting applied to empty cells moves the last cell and makes a sheet count as larger than its contents.

The guidance for Excel has three directional bands. Under 1 million cells works well, 1 to 5 million carries higher risk and calls for narrower requests, and over 5 million is use at your own risk. At 3.4 million, this workbook falls in the middle band, so she narrows what she asks for.

Two read limits also apply. Office reads no more than 5,000,000 cells from one range, and a larger read can fail. Orders, the biggest sheet, stays below that figure; a single sheet above 5 million cells would pass the limit for one read. Separately, one Claude read in Excel returns up to 2,000 cells with data, so Claude will go through a sheet the size of Orders in several steps.